A biochemist who works in Claude Code has a protein of interest and a set of candidate molecules. She wants to predict the protein's structure and screen the candidates without moving to a separate tool, and later she hopes to design binders, meaning molecules or proteins made to attach to a chosen target.

The Boltz plugin covers these jobs. It is listed in the Claude plugin marketplace on claude.com, and its listing describes it this way: "Predict structures, screen molecules and proteins, and design binders with Boltz from Claude Code." Her three tasks match the three uses named there: structure prediction, screening of molecules and proteins, and binder design, all run with Boltz from Claude Code.

To get it, she opens https://claude.com/marketplace/plugins/boltz, where the listing has an install option and a "View source" link to the plugin's source.